Users who want help from Claude with engineering workflows may prefer to keep their current tools in the loop, or they may want something that runs on its own. Both setups are covered by the Engineering plugin in the Claude plugin marketplace, whose listing claims that it works either with a user's existing tools or standalone.